**My streaming Claude tool runner threw halfway through a long job. If I retry, do I loop over it again, and will my earlier tools fire twice?**

You can't iterate a consumed runner again in the TypeScript SDK (`@anthropic-ai/sdk`), so build a fresh beta tool runner from the old one's parameters:

```typescript
runner = client.beta.messages.toolRunner({ ...runner.params });
```

Declare `runner` with `let` so that you can reassign it. `runner.params` carries the conversation up to this point, and the failed turn was never appended to it. The new runner therefore re-issues the turn that failed, and tool calls that had already completed aren't executed a second time. Use this for unparseable tool-input JSON or a connection dropped mid-stream, rethrow `Anthropic.APIError`, and cap consecutive failures.